**Q: Just moved static content to the top of my prompt for caching on the Claude API. Quickest way to see if it's faster?**

Time one request shape with a probe, meaning you measure that single kind of request rather than whole tasks. It's the cheapest route that can see the latency effect of prompt caching, and the same goes for a shorter prompt or a per-call setting. Run the current and changed versions in the same run, with the cache warm.

The limit of a probe is that timing reveals nothing about quality. A faster request isn't yet a win: the change still has to meet your eval, the project's check on answer quality. Until that happens, tag the change *quality not checked* rather than *measured*.